**Code Mode in Claude Code**

Code Mode is a feature that Claude Code, Anthropic's agentic coding tool, added in version 2.1.323. With it switched on, Claude writes JavaScript to call its tools. The changelog labels the feature experimental and opt-in, so a user has to enable it. Instructions are at https://code.claude.com/docs/en/code-mode, which covers both turning Code Mode on and turning it off for an organization.